**Q: I run ML models and never touch a bench. Is the ChEMBL connector in Claude just a medicinal chemist's thing?**

It is meant for you as well. The ChEMBL connector in Claude serves six groups:

- Computational biologists and cheminformaticians build machine learning and QSAR models and run virtual screening.
- Medicinal chemists analyze structure-activity relationships (SAR), optimize leads and find structural analogs.
- Pharmacologists study mechanisms of action, polypharmacology risks and off-target effects.
- Drug discovery scientists identify validated targets and starting points for hit-to-lead optimization.
- Academic researchers investigate drug repurposing.
- Pharmaceutical project teams conduct competitive intelligence, assess target tractability and evaluate ADMET liabilities early in development.

Activity prediction models and large-scale mining of chemical space belong to the first group.